**Q: My custom connector starts from a `.bat` file and fails in the Claude Science desktop app on Windows. Also, where's Model endpoints?**

Both are Windows differences. Custom connectors that run a local command have to start with `npx`, `node`, `python`, or the full path of a program. Connectors launched through `npm` or through a `.cmd`, `.bat`, or `.ps1` file aren't supported. The **Model endpoints** section of **Settings** > **Compute** (NVIDIA BioNeMo NIM) isn't available on Windows. Another difference is that Claude runs shell commands with PowerShell there.

These limits describe the standalone desktop app, which has closed. Access ended on December 16, 2026 (January 8, 2027 for Enterprise), and Claude Science is now in Claude.